Total count or page size? For Admin API lists the answer turns on both the tool and the resource. A cap on total results exists in one combination: member or invite lists requested from the `ant` CLI with `--limit`. The same flag on group or role lists sizes each page. SDK iteration keeps pulling pages on its own, which makes `limit` there a page size too.